**What should step one be in a runbook for rotating the secrets Claude uses from Slack?**

Read the credential before you change it. In the Claude Tag API (beta, Claude Enterprise only), a Bundle credential pairs a secret with hosts and other settings, possibly including a token endpoint. All of them apply to the new secret you send, and someone else might have edited them since you last looked. Fetch the current state and compare it with what you expect. With the Python SDK:

```python
import anthropic

client = anthropic.Anthropic()

credential = client.beta.organization.claude_tag.bundles.credentials.retrieve(
    "apc_01SvpyRQK3nN6eH9uhRA7n1q",
    bundle_id="capp_011CZkZjLP1cWxj5EtMmdgbq",
)

print(credential.allowed_hosts, credential.path_prefixes)
```

Check the remaining settings too, including any token endpoint. Send the update with the new secret once everything matches.